Subtitles for a film festival go through three stages: translate, shorten to fit the screen, and check character names. The developer currently asks Claude for everything in one request, and the festival's editor complains that she never sees the full translation before it gets trimmed.

Prompt chaining fits this case. It means breaking one task into sequential calls to the Claude API. Complexity alone is a weak reason to chain, because current Claude models (Claude 4.6 and later) handle most multistep reasoning internally through adaptive thinking and subagent orchestration, which is delegating work to specialized subagents. Explicit chaining stays useful when you need to inspect intermediate outputs or enforce a specific pipeline structure.

The festival needs both. The developer makes translation, shortening and name checking three separate API calls in a fixed order, and shows the editor the first call's output.